The summarizer behind on-demand compaction (Claude API beta `compact-2026-09-04`) gets the whole conversation, and earlier thinking is part of what it reads. Supplying custom `instructions`, which replace the server's summarization prompt, does not change that. Threshold compaction behaves differently in one case: with custom instructions on a model with preserved thinking (where replayed thinking blocks are checked against the conversation before them), it leaves earlier thinking out.